`xlsx-author` is a skill in the Model Builder plugin for Claude that produces a .xlsx file on disk. It works headless, meaning that it writes the file instead of driving a live Excel workbook. The plugin's marketplace listing says that the skill is intended for managed-agent sessions in which no Office app is open.